# Single agent, subagents, or dynamic workflow: a decision guide

Claude Code and the Claude Agent SDK offer three ways to organize agent work. A single agent handles the whole task in one conversation. Subagents are workers that a lead agent delegates to. A dynamic workflow is a JavaScript script, written by Claude and run by the `Workflow` tool, that spawns and coordinates subagents in code.

**Does the task fit in one context window, with no need for independent verification?** Use a single agent. Most tasks belong in this category.

**Do you need a few specialists and a plan that can change?** Use subagents. They suit work that calls for a small number of specialized workers, for example a researcher and a reviewer, where the lead agent should adjust course as results arrive.

**Does any of the following hold?** If so, use a dynamic workflow:

- The task has too many items or source documents for one context window.
- Verification is something you cannot afford to have skipped.
- The process is one you will run again.

**What a workflow costs.** Many subagents use substantially more tokens, so three habits matter once you choose this option:

1. Spell out the structure in the prompt. State how much verification should run and which stages could use a cheaper model.
2. Look at the cost of each run. A workflow that verifies everything is more expensive than one that verifies nothing, and the prompt sets that level.
3. Size the data realistically. A structure built for 10 claims also works for hundreds of items, and the limit you meet is your token budget.